**Making room before writes start failing**

Staying under 10,000 memories keeps a Claude Managed Agents memory store (beta) able to accept new entries. One way to hold the count down is to look for memories that are stale or that repeat others and remove them while space remains. From a terminal, the command is `ant beta:memory-stores:memories delete`; in Python, it is `client.beta.memory_stores.memories.delete()`. Both correspond to `DELETE /v1/memory_stores/{memory_store_id}/memories/{memory_id}`, which targets one memory by its ID.